**Q: A colleague says a typo in `CLAUDE_CODE_GIT_BASH_PATH` makes Claude Code quit at launch. Mine had a typo and it started anyway. Who's right?**

You both are, for different versions of Claude Code on Windows. Before v2.1.219, a nonexistent path made it exit at startup with `Claude Code was unable to find CLAUDE_CODE_GIT_BASH_PATH path`. Those versions also took any existing file as the shell and never checked its name. From v2.1.219, a missing path, or a file not named `bash.exe`, `sh.exe`, `bash`, or `sh`, causes Claude Code to ignore the variable, auto-detect Git Bash, and log a warning that `--debug` shows.